**Is my subagent's model to blame for this validation error?**

*Sending system context to a Managed Agents session fails with `model_does_not_support_mid_conversation_system`. Our main agent delegates to subagents on different models, so I'm about to swap those out one by one.*

Leave the subagents alone, because the API doesn't check their models. In Claude Managed Agents (beta), a `system.message` event lands on the primary thread only, so the model that matters is the agent's primary model.

That validation error means the primary model doesn't support mid-conversation system injection, which is the ability to add system-level context after a session is underway. The API rejected your `system.message` event for that reason. Changing subagent models won't clear it. To send system messages, the agent needs a primary model that supports `system.message`.